Where are beta flags defined as constants for Java developers using the Claude API? They are not among the beta message types, even though the package names look alike. The constants sit one level higher in the Claude API Java SDK's package tree, at `com.anthropic.models.beta` without the `.messages` suffix, and the type that defines them is `AnthropicBeta`.

```java
import com.anthropic.models.beta.AnthropicBeta;
```